A procurement lead has given up on intake forms where a single numbered question hides five more inside it and runs off the bottom of the screen. The cold-start-interview skill in the `legal-builder-hub` plugin, part of the anthropics/claude-for-legal repository, sets a batch size meant to prevent that. "Never ask more than 2-3 questions in one turn" means 2-3 answerable prompts, and subparts count. One question with 5 subparts is 5 questions, which is over the limit.

The skill gives Claude a practical test: can the user answer without scrolling? If the questions don't fit on one screen, there are too many. Where possible, Claude is to prefer structured tap-through questions, where she picks an option, because they require neither scrolling nor typing.